**The Anrok plugin takes actions**

The Anrok plugin for Claude is not limited to reading Anrok tax data. Its Claude marketplace listing names four actions that it can take: create a transaction, add a customer, upload a certificate, or map a new product to the right tax category. The listing presents these as the step after reading, introducing them with the words "Then take action". Among the plugin's tools are `create_or_update_transaction`, `create_customer`, `create_certificate` and `create_product`.